During a Slack cleanup, an operations manager deleted the #warehouse channel and created a new one with the same name. Claude works in the new channel, but the company's gateway now refuses its requests.

The refusal follows from how Claude Tag assigns identities in Federated agent access. An agent belongs to one Slack channel, except in cases such as a public channel shared with another workspace in the Enterprise Grid. Deleting and recreating a channel creates a new agent with a new ID, which starts with `cagt_`.

The agent ID ends the `sub` claim (the subject) of the identity token, so a gateway rule pinned to the old channel's subject names an agent that the new channel doesn't use. The gateway's owner can find the new channel's full subject on its **Advanced** tab in the console and update the rule.